**Troubleshooting a Python tool loop on the Claude API**

These checks compare your code with the Claude Cookbook customer service agent recipe (April 3, 2024, model `claude-opus-5-5`), where your own functions run the tools that Claude requests.

**The first content block isn't the tool call.** A response that requests a tool can place a text block ahead of the `tool_use` block. Select by type, then read `name`, `input` and `id`:

```python
tool_use = next(block for block in response.content if block.type == "tool_use")
```

**Only one tool request gets handled.** That expression returns the first `tool_use` block in the response and ignores any others.

**You are unsure how to send the result back.** The recipe sends three messages in order: the original user message, `{"role": "assistant", "content": response.content}`, and a user-role message with this content:

```python
[{"type": "tool_result", "tool_use_id": tool_use.id, "content": str(tool_result)}]
```

Check that `tool_use_id` is the id from Claude's block, which looks like `toolu_01K1u68uC94edXx8MVT35eR3`, and that the result has been converted to a string.

**The follow-up request differs from the first.** Every Messages API call in the recipe includes the tool list, including calls that carry results: `client.messages.create(model=MODEL_NAME, max_tokens=4096, tools=tools, messages=messages)`.

**An unknown ID produces no exception.** The simulated functions return ordinary values instead. `get_customer_info` gives "Customer not found", `get_order_details` gives "Order not found", and `cancel_order` gives `False`, against `True` for a known order.

**The final reply is `None`.** The recipe reads the answer with `next((block.text for block in response.content if hasattr(block, "text")), None)`. The `None` default appears when the last response contains no text block.